**A teammate gave me this idle handler for following Managed Agents workflow runs. What happens if the session hits its budget or the agent gives up on an error?**

```python
case "session.status_idle":
    if not open_runs and event.stop_reason.type == "end_turn":
        break
```

The loop just keeps waiting. In this Python pattern for Managed Agents (beta) dynamic workflows, `open_runs` is the set of unfinished run IDs, and every idle except `end_turn` with an empty set falls through. The stop reasons `budget_reached` and `retries_exhausted` need your own code.

For `budget_reached`, a run that ends during the pause gets the agent's turn only after you raise or remove the budget. For `retries_exhausted`, don't count it as done. If the session resumes `running` by itself, wait for the next idle; otherwise send a `user.message`, or read each run's result from its `workflow_run.status_ended`.